**`${CLAUDE_PLUGIN_ROOT}` in Claude Code plugins**

`${CLAUDE_PLUGIN_ROOT}` resolves to the absolute path of the plugin's installed version. Use it for scripts, binaries, and config files bundled with the plugin, as when an MCP server starts from a bundled file:

```json
"command": "node",
"args": ["${CLAUDE_PLUGIN_ROOT}/server.js"]
```

The path changes when the plugin updates. Files that have to survive an update belong in `${CLAUDE_PLUGIN_DATA}`, the plugin's data directory, which is kept across updates.